Halfway through writing reteaching notes, a seventh-grade teacher realizes he never decided which mistakes signal missing earlier skills. His notes just say "review."

The k12-check-for-understanding skill in anthropics/k12-teacher-skills settles this before any item is designed. With the Learning Commons Knowledge Graph connector available, it has Claude call `find_standards_progression_from_standard` backward and forward, then extract three things:

1. Prerequisite understanding: what a student must already have. The specific prior standard codes are kept, because the teacher guide routes prerequisite-gap responses to a named one.
2. The standard's unique demand: what a student learns at this grade that they didn't know before and won't yet formalize later.
3. The on-grade versus off-grade error line: which errors mean a prerequisite gap and which an on-grade confusion. This is decided here, not at write-up time.